When no request from Claude receives the access token from a Claude Tag `oauth2_jwt_bearer` credential, check whether the token response carries an `instance_url`. Salesforce's response does. In that case the token is sent to the host of that URL and nowhere else, so that host has to appear in the credential's `allowed_hosts` list. The host of `token_endpoint` is a different matter: Claude Tag itself makes the token exchange, so `allowed_hosts` has no need of it. Both rules apply in the Claude Tag API, a beta for Claude Enterprise organizations.